The session viewer, the Claude Console tool for inspecting what an agent did in a Claude Managed Agents session, is in beta on every model. Managed Agents has beta status for all models on the Claude API and on Claude Platform on AWS. For Managed Agents the viewer is always on. The required beta header is `managed-agents-2026-04-01`.